**Plugins and skills** is the admin setting to turn on when Claude Code's `/ship` or `/steward` prints `Bundled skills are disabled by your organization's policy` and doesn't start. `/ship` opens a pull request, and `/steward` has Claude keep working on one that is already open. Ask an Owner to make the change, at https://claude.ai/admin-settings/skills?tab=policy.